**Q: The `slch_` ID we saved last quarter returns 404 now, though the Slack channel still exists. What makes Claude Tag issue a new one?**

The Claude Tag API (beta, Claude Enterprise organizations only) gives each set-up Slack channel a `slch_` ID and each set-up workspace a `slws_` ID. Exactly two events change those IDs:

- **Removal:** the channel or workspace was removed and then set up again.
- **Replacement:** someone set a channel up again in claude.ai while read-only mode was off, which can replace its record.

After either event, the old ID returns `404`. To get the current ID, filter List Slack Channels by `slack_workspace_id` and `slack_channel_id`. Keep in mind that a channel your organization doesn't own returns the same `404` as one that doesn't exist.